**`anthropic.BetaMessageParam` for tool runner messages**

`[]anthropic.BetaMessageParam` is the type of the `Messages` field given to the beta tool runner in the Anthropic Go SDK. It belongs to the Beta namespace, the family of types and helpers with `Beta` in their names. A user turn is built with `anthropic.NewBetaUserMessage`, which wraps a text block made by `anthropic.NewBetaTextBlock`. The slice goes inside `anthropic.BetaMessageNewParams`.

```go
Messages: []anthropic.BetaMessageParam{
    anthropic.NewBetaUserMessage(anthropic.NewBetaTextBlock("What's the weather in Paris?")),
},
```